**The preserved-thinking check and client-side pruning**

The preserved-thinking check runs on some Claude models, and it changes what a client-side edit of conversation history costs. On a model that runs it, editing or pruning earlier turns from the application invalidates the thinking that came later in the conversation. That effect is added to the one that every edit has, which is breaking the prompt cache from the edit point. A client-side prune in a Claude API application therefore has to be gated on whether the model in use runs the check.